**Auto mode as a middle path**

Auto mode in Claude Code is described by Anthropic as "a middle path." It lets users run longer tasks with fewer interruptions while introducing less risk than skipping all permissions. Anthropic presents it as a safer long-running alternative to `--dangerously-skip-permissions`, the flag that bypasses permission checks. The mode was introduced on March 24, 2026, and in it Claude makes permission decisions on the user's behalf with safeguards monitoring actions.